**Briefing: onboarding an Infor M3 plant in Claude for Manufacturing**

A plant whose ERP is Infor M3 answers the same scoping questions as a NetSuite plant during the Claude for Manufacturing plugin's `onboarding` skill, but in M3's terms. The answers go into the `### ERP scope` section of the plant profile, and the reference file `erp-scope.md` shows which lines change.

*Lines that differ for M3.* They are Calls, Company / division, Facilities and Warehouses, Cost fields, Operation time unit, and Source of truth. Company and division are taken from the signed-in user. Operation time unit records the unit in which the plant's work centers report setup and run time, and operation times are not costed until it is recorded.

*The Calls line.* Where a NetSuite profile lists record types, an M3 profile lists M3 calls. The sample reads:

```markdown
- **Calls:** MMS200MI, MMS060MI, PMS100MI, OIS100MI head, MWS411MI, PPS200MI,
  CRS620MI - answer. MMS200MI_GetItmPrice, OIS100MI_SearchQuotation - not used
```

Seven entries are shown as answering, from MMS200MI through CRS620MI. Two, MMS200MI_GetItmPrice and OIS100MI_SearchQuotation, are marked as not used. During onboarding, each call is checked once with a narrow filter and described as answers, empty or fails. A failing call is reported with its error and marked **not checked**.

*Unanswered lines.* Any ERP scope line still waiting for an answer must say **not set** and appear on the gaps list. If the plant has not yet said what unit its work centers use, for instance, the Operation time unit line stays in place with that wording. The reference file rules out dropping such a line, since an omitted line reads as "nothing to configure."